Two organization settings for Claude Meetings deal with members' connectors, and the Claude Compliance API (`GET /v1/compliance/activities`) tracks them separately in the `updates` of `ClaudeOrganizationSettingsUpdated` activities. When the change concerns members speaking a request to Claude in a meeting for something that needs their connectors, the update's `type` is `claude_meetings_voice_requests_enabled`. When it concerns Claude using a member's connectors at that member's request during a meeting, the `type` is `claude_meetings_member_connectors_enabled`. Old and new values, in `previous_value` and `current_value`, are optional booleans that may be null.